**Question:** I maintain an MCP server and follow the spec proposals fairly closely. One of them now says "Accepted". That means it's finished, with working code behind it, yes?

**Answer:** No. For a Model Context Protocol (MCP) Specification Enhancement Proposal (SEP), which is a proposal for a major change to the protocol, Accepted means that the SEP has been accepted and is still awaiting its reference implementation. The acceptance has happened, but the implementation is outstanding. The status you are thinking of is Final, which is defined as finalized with the reference implementation complete. SEP-3398, "Release Cycle Updates", a Process SEP created on 2026-09-17, is an example of one listed as Accepted.